Reading an API response, a bookkeeper at a design studio spots "2500" next to USD and messages her developer in alarm: is the reporting agent really allowed to spend two and a half thousand dollars?

It is not. In Claude Managed Agents (beta header `managed-agents-2026-04-01`), a deployment is a configured instance of an agent, and its budget is the spend ceiling for future sessions. The deployment object shows it like this:

```json
"budget": {
  "max_list_cost": {
    "amount": "2500",
    "currency": "USD"
  },
  "type": "limit"
}
```

The `amount` is a string counted in cents, so "2500" means $25 and "500" would mean $5. Any dashboard the developer builds on this field has to parse the string and divide by 100 to display dollars.